**Splitting a very large job**

Owen, a data engineer at a news archive, has 250,000 old articles to summarize with Claude. He planned to put them all into one upload and is unsure how the body should look.

The Message Batches API takes them through `POST /v1/messages/batches` (beta endpoint), but the `requests` array in the body holds at least 1 and at most 100,000 items, so Owen needs at least three batches. Each item is an individual request to create a Message. It consists of a `custom_id` string that Owen chooses and a `params` object holding the Messages API creation parameters for that one request:

```json
{
  "requests": [
    {
      "custom_id": "article-1",
      "params": {
        "model": "YOUR_MODEL_ID",
        "max_tokens": 1024,
        "messages": [{"role": "user", "content": "Summarize: ..."}]
      }
    }
  ]
}
```

He replaces `YOUR_MODEL_ID` with his chosen model and skips any empty chunk, since an empty array falls below the minimum.